**Multiple contacts, same signal. What's the suggested move, and which skill runs it?**

When several contacts show the same signal, the watchlist skill in the Common Room plugin (anthropics/knowledge-work-plugins) suggests one of two steps: enroll those contacts, or push them to a call list. The watchlist skill does not carry out either step itself. It hands them to contact-actions, another skill in the same plugin, because sequences, call lists and CRM exports all go through contact-actions. The watchlist skill's own writes, made after the seller approves them, cover contact and company records, segments and account notes.